**Scripting many subagents in a HIPAA-configured organization**

Running a large number of subagents from a script is allowed with protected health information (PHI) when a Claude Enterprise organization has applied the HIPAA configuration, which extends Anthropic's Business Associate Agreement (BAA) to Claude Code and Cowork sessions on a member's own computer. An Owner has to act first by opening Organization settings > Claude Code and enabling the feature, since it starts off. The feature is called dynamic workflows, and the BAA covers it.